**Giving Linux users the virtualization access that Claude Desktop tasks require**

Tasks depend on the device's virtualization, so every person who works on a Linux device with the offline package of Claude Desktop on third-party (3P) must be granted access individually. Finish with a full restart of the device, since a fresh login doesn't always apply the change. Access comes from membership in the `kvm` group, added once per user with `sudo usermod -aG kvm <username>`.